**Does Anthropic's daily storage check cover every bucket we've connected? I assumed `external_storage.failed` would catch trouble with any of them.**

Coverage is narrower than that. The daily check behind the `external_storage.failed` and `external_storage.recovered` events, part of Claude API organization webhooks (beta), covers two kinds of customer-owned storage bucket:

- Each bucket that a workspace uses for Sealed Safety Data.
- Each bucket in the `draining` status, meaning that workspaces have stopped using it.

So a `draining` bucket is still checked even though your workspaces have moved off it. For a bucket that receives only Transcripts and Safety Cases, don't rely on these events.